**How to run a playbook proposal review in the Commercial Counsel plugin**

These steps apply to the `review-proposals` skill of the `commercial-legal` plugin in Anthropic's anthropics/claude-for-legal repository. The proposals are suggested updates to a team's playbook, produced by the plugin's playbook-monitor agent.

1. **Start the skill.** Type the command with nothing after it:

   ```
   /commercial-legal:review-proposals
   ```

   No arguments are needed, since the skill works from the pending proposals file. The skill's examples also show it running automatically after playbook-monitor notifies you.

2. **Let Claude load the agent.** The skill instructs Claude to load the playbook-monitor agent first and run that agent's Step 5, which is the review and approval flow.

3. **Check whether there is anything to review.** When the proposals file is missing or empty, the skill has Claude reply "No pending proposals. Playbook is up to date." and stop there.

4. **Decide on each proposal in turn.** Claude is told to bring up proposals one at a time and to show the full proposal block for each. Choose one of the four options offered: Accept, Reject, Edit or Defer.

5. **Read the closing summary.** Once every proposal has been resolved, the skill directs Claude to summarize what changed. The proposals file is archived after that summary is shown.